Rolling up gas and fees in TRES Finance takes one setting, `fees: ONLY`, with nothing added, because it already selects both GAS and FEE sub-transactions. Pairing it with `subtxType: GAS` adds no coverage and wrongly leaves the FEE sub-transactions out. When a rollup rule should aggregate transactions together with their fees the value is `INCLUDE`, and when it should aggregate them without fees it is `EXCLUDE`. All three belong to the rule's `fees` field, as described by the TRES Finance plugin's tres-rollup-rules skill for Claude Code.